**Decision guide: is ANJU Singapore Property Search the right plugin?**

*What does it search?* The plugin works with ANJU, the site at anjuspace.com, and with Singapore homes. Its component anju-property-search looks for homes to buy or rent among HDB flats, condos, executive condos and landed houses, and helps the user decide between them. A second component, Anju, provides the connection to anjuspace.com.

*Does it help after the search, or only find listings?* It goes further than finding homes. The plugin teaches Claude to use ANJU's tools for four kinds of follow-up work: comparing homes, checking HDB price history, seeing what's nearby and checking commute times. The price history it names is for HDB.

*Who made it?* The developer is Shark Bunny Studio Pte. Ltd. The plugin carries the Verified developer tier in the Claude marketplace, a label given to plugins from developers whose identity Anthropic has verified.

*Where does it appear in the marketplace?* It is listed under the categories Travel and Websites.

Someone choosing between Singapore homes for purchase or rent, who wants comparisons, nearby places, commute times or HDB price history within a conversation with Claude, falls within what ANJU Singapore Property Search describes.